Imagine that Claude, working in a cloud session that continues a Claude Enterprise chat, runs a script that writes a scratch file and then hands the user a finished spreadsheet. The scratch file remains in the session. The Compliance API provides no way to download it, and it shows up under neither `generated_files` nor `files`. Files kept in the session like this are among the things Get chat messages leaves out.